Each time Olu, an infrastructure administrator, restarts the Claude apps gateway that his developers use with Claude Code, the text logs show a boxed message about the public internet. He wondered whether his latest configuration edit had broken something.

The message relates to the gateway setting `access_control.allow_cidrs`, and it appears while that setting is empty. CIDR is a notation for ranges of IP addresses. Earlier versions showed a start-up warning for this case. Claude Code 2.1.329 (November 19, 2026) changed the warning to a notice at every start, boxed in text logs, with this instruction: never expose the gateway to the public internet.

Olu should read the notice as a sign that `access_control.allow_cidrs` has no entries, expect it at each start for as long as that holds, and confirm that the gateway can't be reached from the public internet.